**Q: Surely a Claude Managed Agents agent gets rejected unless it has tools attached, and `model` has to be a simple ID string?**

Neither belief holds. In Claude Managed Agents (beta, header `managed-agents-2026-04-01`), exactly two fields are required: `name`, a human-readable label, and `model`, the Claude model that powers the agent. Everything else, including `tools` and `system`, is optional.

The `model` field takes two forms. A string such as `"claude-opus-5-6"` names the model. An object carries `id` along with settings such as `speed`, `effort` and `inference_geo`:

```json
{"id": "claude-opus-5-6", "speed": "standard", "effort": "high", "inference_geo": "global"}
```

Use the object form when you want to set those values yourself; the API fills in defaults for `model` fields you omit, such as `effort`. On Amazon Bedrock, some agent setup works differently.